**Surely benchmarking is free, since I'm only running a stopwatch around my Claude API requests?**

The stopwatch is free, but the requests are billed. Timing a latency change means running tasks against the Claude API, and a fair comparison times the current setup beside the change, on the same tasks and from the same client, because latency varies with traffic load and time of day. Those measurement runs spend real API money, so estimate the expected cost and budget for it before starting.

Match your expectations to the amount. A small measurement budget buys directions with rough sizes: you learn which way a change moves the wait and approximately how far. When a difference falls inside the noise, the honest result is "can't tell". Reading code and existing logs costs nothing, so do that first.